The startup checks for sandboxes are something to run yourself if `egress.mode` is `closed` or `gateway` on Kubernetes and self-hosted Claude Managed Agents is being upgraded from 0.16.0 or earlier. Close any open route that they reveal. A sandbox doesn't start if it can reach the internet over IPv6, and it doesn't start if it can reach node-level DNS such as NodeLocal DNSCache.